Yuki is reviewing a hosting report for her MCP server's JSON description and sees cross-origin access tested both by a server-side probe and by her own browser. She wants to know which result to believe.

The report is **Server Card Hosting Checks** in the MCP Inspector web client (since version 2.21.0), and the description is a Server Card. CORS, the set of cross-origin rules, is checked twice on purpose. The probes from the Inspector's Node backend can read every header, so they can name exactly what is missing. Only a browser enforces CORS, however, which makes the **CORS (this browser)** group, a real `fetch` from the Inspector page, the ground truth.

Yuki should take the verdict from the browser group and use the backend's findings to learn which header to fix.